**AdWhispr Ads: Research and Execution in One Claude Plugin**

AdWhispr Ads is a plugin in the Claude marketplace that adds two advertising capabilities to Claude. The first is competitor ad intelligence, meaning research into the ads that other brands are running. The second is campaign execution, meaning the launch of the user's own ads. Its listing summarizes the scope as researching any brand's live Facebook and TikTok ads, finding the user's real competitors, and launching campaigns on Google, TikTok, and Meta from chat.

The research half starts with public data. AdWhispr can ingest the entire public ad library of any brand from Meta and TikTok. The listing also says that it finds verified competitors, which it describes as those actually running ads in the user's niche right now.

Users can search ads semantically, that is, by the concept behind an ad. "Social proof" and "founder story" are the two sample concepts that the listing gives. When AdWhispr pulls a brand's TikTok ads, it puts the proven winners first. For keywords, the plugin retrieves real Google Keyword Planner data on any topic.

The execution half depends on the user's own ad account. A Meta, Google, or TikTok account is connected once through OAuth authorization, and complete campaigns can then be launched from the conversation. The supported types are Google Search, Performance Max, TikTok video, and Meta ads in single-image or carousel format drawn from the user's own creative library.

The platforms differ slightly between the halves. Ad library research covers Meta and TikTok, Google contributes keyword data, and campaigns can be launched on all three.